**Matching text in a Notion query**

Finding Notion rows by their text can be done in several ways through the API. Exact comparison uses `equals` or `does_not_equal`, substring checks use `contains` or `does_not_contain`, position checks use `starts_with` or `ends_with`, and presence checks use `is_empty` or `is_not_empty`. Text conditions also apply to `url`, `email` and `phone_number` properties. According to Anthropic's notion-api skill in claude-tag-plugins, these eight conditions are the ones supported by the `title` and `rich_text` property types.